Meko is reached through a remote MCP (Model Context Protocol) endpoint. Its Claude marketplace listing says that, as a result, any MCP-capable agent can use it. The examples it names are Claude, Cursor and Codex, along with other AI chat apps that have MCP. What these agents reach is Meko's shared context of agent memory, conversations and knowledge base documents.